About 7 points separated the highest and lowest of three artifacts generated from the very same prompt in one hill-climb, the iterative edit-and-measure loop run on a Claude-powered app's eval. Rescoring a fixed artifact moved the train mean by only around ±1.4. Since the loop had judged each edit against just one baseline artifact, none of its changes could be distinguished from the default. The 7-point figure reflects build variance, the randomness of the step that generates the scored artifact.